Medgate's Claude Code pilot went beyond coding and covered project management as well. At the telemedicine provider, Claude Code analyzed Azure DevOps issues and Jira tickets. It automatically generated implementation plans and broke complex healthcare features down into manageable tasks, according to Anthropic's case study on the three-month pilot that Medgate ran with the consultancy OWT.